**A second model for strategy in a Managed Agents session**

Sometimes an agent's plan would benefit from another model's view before the turn is over. Since August 7, 2026, the primary thread of a Claude Managed Agents session has been able to seek strategic guidance mid-turn from a designated model. That model cannot be less capable than the agent's own. The role is called the advisor, and it is set up by adding a `{"type": "advisor"}` entry to the agent's multiagent roster with the `model` that should be consulted.